**My build script used to write into a folder under my home directory, and since updating Claude Code it fails when sandboxed. Did something change?**

Possibly, if you moved to Claude Code 2.1.326 or passed through it. That release changed sandboxed commands on macOS, Linux and WSL so that, by default, they no longer write to some sensitive home folders. The changelog doesn't list the folders. Some of them can be opened up again with the `sandbox.filesystem.allowWrite` setting, placed in either your user settings or managed settings. Note the word "some": the 2.1.326 entry does not say that every newly protected folder can be allowed this way.